Each time a sailor sends a message, a passage-planning assistant on Claude Opus 5.5 first measures the request's size and only then asks for a reply. After the developer began trimming old weather tool results, that measuring call started returning HTTP 400 with "The block is bound to a different conversation."

The cause is preserved thinking. Every `thinking` block's `signature` records the `system` prompt, tools and messages before it, and `/v1/messages/count_tokens` verifies replayed blocks just as `/v1/messages` does. With `thinking.block_binding.prefix_mismatch_behavior` in `error` mode, a mismatch produces the same 400 on both endpoints, together with the unpublished `anthropic-thinking-prefix-mismatch` header when that is present. Since this app counts first, the error appears at the counting step. The counter itself is fine; the trimming changed history that had already been sent, and resending an identical body fails again.